Students hold long back-and-forth chats with a chemistry lab-prep tutor built in Ruby on Claude Fable 5.2. The provider has no server-side refusal fallback, so the client was created with `Anthropic::BetaRefusalFallbackMiddleware`, which lets the Anthropic Ruby SDK retry refused requests on another model. The developer is unsure whether the accompanying state object should be made per message, per chat or once for the whole app.

The answer is one per conversation. Create a single `Anthropic::BetaFallbackState.new` when a chat begins, then pass that same object as `request_options: {fallback_state: state}` on each `client.beta.messages` call in that chat. The `fallbacks` parameter stays out of these requests.

```ruby
state = Anthropic::BetaFallbackState.new  # once per conversation

response = client.beta.messages.create(
  model: provider_model_id,
  max_tokens: 16000,
  messages: history,
  request_options: {fallback_state: state}
)
```